Improved purchase lookup, support ticket analytics, holistic updates to help documentation, keyboard shortcuts for ticket replies, sorting by creator earnings, and removing assigned tickets from the "all" queue have one thing in common: these feature developments were led by customer support staff. Anthropic's case study credits them to the new capabilities that Claude gave the support team at Gumroad, the e-commerce platform for digital creators.